**Can I just tell the initiating-coverage skill to write the whole report in one go?**

No. The initiating-coverage skill, part of the equity-research plugin in Anthropic's financial-services GitHub repository, runs one task per request. An initiation report is a first-time coverage report on a company, and the skill splits the work into five tasks, so a full report takes five separate requests. You name the task in each prompt:

```
"Use initiating-coverage skill, Task 1 for Tesla"
"Do Task 2 of initiating-coverage for Tesla"
```

Once a task is complete and its outputs are delivered, you review them and then ask for the next one. The sequence continues that way until Task 5 is done.